**Requiring an access token before a Python MCP server runs its tools**

Protecting tools over HTTP means telling a Model Context Protocol (MCP) server who issues tokens, what its own URL is, which scopes a token must carry, and which code checks the token. In the Python SDK, the first three go into `AuthSettings` and the checker, a custom `TokenVerifier` subclass, goes into `token_verifier`. Both are passed to the `MCPServer` constructor, and `@mcp.tool()` then registers each tool. SDK versions before 2.2 ignore `validate_token_resource`.

```python
mcp = MCPServer(
    "Math",
    token_verifier=JWTTokenVerifier(),  # a TokenVerifier subclass
    auth=AuthSettings.model_validate(
        {
            "issuer_url": "https://auth.example.com",
            "resource_server_url": "http://localhost:3000/mcp",
            "required_scopes": ["mcp:tools"],
            "validate_token_resource": True,
        }
    ),
)
```